**Support ticket: no Encryption key field on a Claude Platform workspace**

**Reported by the customer.** An Organization Admin added and verified an AWS KMS key for customer-managed encryption keys (CMEK) in the Claude Console. After selecting a workspace on the Data retention page, the admin found no **Encryption key** setting to attach it with.

**Cause.** The organization has legacy zero data retention (Legacy ZDR). In such an organization, **Encryption key** shows up only after **Standard data retention** is selected for the workspace.

**Warning sent before the fix.** Be certain about both the workspace and the key. An attached key stays attached: it can't be removed from the workspace, and it can't be replaced. Should the key be deleted, Anthropic can't recover the data under its protection.

**Steps sent to the customer.**
1. Pick the workspace from the dropdown menu at the top of the Data retention page.
2. Select **Standard data retention**, and the **Encryption key** setting appears.
3. Choose the key under **Encryption key** and click **Save**.

After **Save**, expect two acknowledgments. Any admin attaching a key selects the checkbox confirming that they have read the CMEK documentation and clicks **Confirm**. An admin in a Legacy ZDR organization also clicks **Accept** on the data retention terms. The Console reports **Workspace settings updated.** for a completed attachment.

**Follow-up question.** The admin asked how to observe the key in use. Once the key takes effect, the audit log at the cloud provider records the calls that Anthropic makes to it.